You can keep credentials out of the code that calls the Claude API in either of two ways. The first is to log in from the terminal and pass no arguments when constructing the SDK client:

```bash
ant auth login
```

The second is to put the API key in the environment under the name `ANTHROPIC_API_KEY`. These same two steps are the usual fix for an Unauthorized response, which the Claude API sends as status 401 with error type `authentication_error`.